When a Claude Code subagent returns output marked as partial, it may have reached the cap on its agentic turns. The work isn't a dead end, since Claude can resume that subagent so it continues. You set the cap with the `maxTurns` field in the subagent file's frontmatter, written in camelCase like other multi-word fields. Labeling the result as partial depends on running Claude Code v2.1.246 or later.